**Q: Does it wreck Claude's chain of reasoning when some other model, either a fallback or a non-Anthropic one, answers a turn in the middle?**

It doesn't, provided you keep sending the whole conversation. Add another provider's turn at the end as `text` and `tool_use` content, and the thinking blocks holding Claude's earlier reasoning stay valid.

A fallback after a refusal has a temporary gap. None of the permitted fallback models can read the refusing model's thinking, so the fallback answers that turn without it. Once the conversation is back on the model you requested, that model reads both its own thinking and the fallback model's. One caution applies: a turn that holds a `fallback` block has its own rule about which blocks to leave out when you send it back.